**`disableSideloadFlags` and the `--plugin-dir` flag in Claude Code**

`disableSideloadFlags` is a key in Claude Code managed settings, the settings that an organization deploys to its users. When it is `true`, Claude Code rejects `--plugin-dir` at startup. This command then exits:

```bash
claude --plugin-dir ./any-mod
```

Its message starts with the following text:

```text
--plugin-dir is disabled by your organization's managed settings (disableSideloadFlags)
```

An administrator can run the command on a test machine to confirm the policy. The setting also rejects `--plugin-url`, `--agents` and `--mcp-config`.